A board-game rules referee tags four blocks of its prompt for reuse: the core rulebook, an expansion, the errata and the table's house rules. The developer now wants the players' running questions reused as well and plans to add a request-wide setting.

In the Claude Messages API, those tags are explicit cache breakpoints (`cache_control` on a content block), and the request-wide setting is automatic caching (`cache_control` at the top level). The two are compatible, but a request has only 4 breakpoint slots, and the automatic breakpoint takes one. Four explicit breakpoints plus the top-level field leave no slot free, so the API answers with a 400 error.

Removing one marker, for example the one on the expansion, leaves three explicit breakpoints and room for the automatic one. On Amazon Bedrock (`bedrock-runtime`), the top-level field fails regardless of the count.